**Q: Does prefix_diff.py grade a whole captured conversation pass/fail, like a test suite?**

It works pair by pair. The script takes the Claude API request bodies of one conversation and labels every pair of consecutive requests `MATCH` or `MISMATCH`. A mismatch comes with a verdict in the API's own vocabulary:

```text
kind=system_changed; pattern=system_rerendered; sections=system; changed_validated=system.0
```

Here the system prompt differed between the two requests. That matters for preserved thinking, where a thinking block's signature must match the conversation sent before it (Claude Fable 5.1 and 5.2, Mythos 5.1 and 5.2, Opus 5.5+, Sonnet 5.5+, Haiku 5.5). Treat the `pattern` field as the script's guess; the API's response header overrides it when they differ.